**Troubleshooting: a Plugin installation setting write fails in the Claude Plugins API**

This entry covers `POST /v1/organizations/plugins/{plugin_id}/installation_settings/{target}`, the Set Plugin Installation Setting endpoint.

*First check the organization.* The Plugins API is limited to Claude Enterprise organizations. A Claude Platform (Claude Console) organization has no access to it, and an organization with HIPAA readiness enabled has none either.

*The call returns 404.* Find out who owns the Plugin. Installation settings belong to organization-owned Plugins. A member-owned Plugin has shares in their place, so this path answers 404 for it.

*The call returns 503 with `x-should-retry: true`.* Several writes for the same Plugin may have reached the server at the same time. The server works through such writes one after another and can answer some of them with `503` instead of applying them. Repeating the write is safe: wait a second or two and send it again. To prevent the problem, send a Plugin's installation-setting writes one at a time.

*The call returns 403.* Open the response body and read `error.details.error_code`. The code specific to this endpoint is `sandbox_egress_restricted`, which comes with HTTP status 403. The general HTTP errors that any method can return are possible too, so the status alone does not identify the code.

*A bulk job runs out of request allowance.* The limit is 60 requests per minute per organization. It is not reserved for this endpoint: every Plugins API request that creates, changes or deletes something draws on the same 60, so other jobs in the organization count against it.